Backend developer Ivan signs in to Claude Desktop on 3P through the Windows account picker and expects the same picker when he starts Claude Code in his terminal. It never appears, and he asks his administrator why.

Claude Code in the terminal doesn't use the OS identity broker, the operating system's built-in Microsoft sign-in component. An administrator who manages Claude Code in the terminal from the Enterprise Admin Console, with a connection whose sign-in flow is `broker`, can turn on a switch that lets Claude Code sign in with the browser while Claude Desktop keeps using the broker.

The administrator should weigh the storage difference first. With brokered sign-in, Claude Desktop keeps only a reference to the signed-in account unless it falls back to the browser. Claude Code, once allowed browser sign-in, can store a refresh token on the computer.